`get_a_whiteboard`, a tool on Zoom Whiteboard MCP (Model Context Protocol), returned a list-style payload containing the matched whiteboard rather than an obviously single-object payload. That observation is recorded in the Whiteboard MCP reference of the partner-built Zoom plugin for Claude. The reference advises parsing the response shape actually received from the live server instead of assuming that the tool name implies a unique-object response.